**Do the claude-code-playground demos record the failures too? My understanding is that each write-up lists the model, the prompts and whatever went wrong.**

Yes, that's correct. In the `demos` directory of Anthropic's GitHub repository anthropics/claude-code-playground, the layout is one folder per demo, and every demo follows a shared template, `_template/README.md`. A write-up based on that template includes the model used, the prompts, and what did not work. One condition applies to the model: the demos use publicly available models only. The Anthropic DevRel team, which maintains the repository, offers no guarantee that an entry still works, because examples may break as Claude Code, the Claude API and the models change.